**Q: Am I right that the market share and competitor charts in the initiating-coverage skill all come from the same part of the company research?**

Yes. In Task 4 (Chart Generation) of the initiating-coverage skill, from the equity-research plugin in anthropics/financial-services, three charts share one input: chart_16 Competitive Positioning, chart_17 Market Share and chart_18 Competitive Benchmarking all draw on the Competitive Landscape section of the Task 1 (Company Research) document. The market size chart is different. chart_15 Market Size Evolution takes its data from the Market Opportunity (TAM) section of the same Task 1 research, where TAM stands for total addressable market. All four charts belong to the skill's 25 required charts.